**What headers does Get External Storage take?**

*I've used the Claude API for a while and I'm adding a call that reads one of our External Storage buckets. Does it need a beta flag, and what version values should I send?*

Get External Storage (`GET /v1/organizations/external_storage/{external_storage_id}`) belongs to the beta organization API. It accepts two headers: `anthropic-version`, an optional string, and `anthropic-beta`, an array of beta names. The documented examples, both for `api.anthropic.com` and for Claude Platform on AWS, send these values:

```
anthropic-version: 2026-10-21
anthropic-beta: efs-2026-10-01
```

Only `anthropic-version` is marked optional. With the request in place, the endpoint returns the External Storage, meaning a bucket in your organization's own cloud account that Anthropic writes inference data to.